A freelance translator has just installed a browser assistant and is deciding what to hand it first. Paying her bills online and tidying her saved passwords are at the top of her list.

Anthropic recommends against both for Claude in Chrome. It advises skipping banking, financial transactions, health records, password management, sensitive personal data and anything with credentials she wouldn't share. The reason is that hidden instructions on a page can try to redirect Claude's actions, and the built-in defenses aren't foolproof.

Anthropic suggests starting with trusted sites and workflows she already knows well, where she is comfortable having Claude take actions. Her use must also comply with Anthropic's acceptable use policy.